Fatima tracks accepted risks for a nonprofit's Claude organization. Her tally counts every sign-off it finds as current, including one whose review date passed in spring.

The Compliance API's security posture endpoint, `GET /v1/compliance/organizations/{organization_id}/security_posture`, still returns a control's `attestation` after it stops being in effect, so she has to check its `state`. Only `in_force` means in effect. `check_passing` means that the automatic check passes. `review_due` means that the end date, also called the review date, has come. `setting_changed` means that the automatic check fails, either on a different value from the one whose risk was accepted or after the accepted risk was recorded as ended. The API does not send a null `state`, and an unknown value reads as not in effect. In Python:

```python
a = control["attestation"]
in_effect = a is not None and a["state"] == "in_force"
```